**Why the hostname is settled before the IdP is touched**

The redirect URI entered in the identity provider has to carry the same host as `listen.public_url`, so the name must be chosen up front. With it fixed, an administrator creates an OIDC web application, points its redirect at `https://claude-gateway.<your-domain>/oauth/callback`, and records the `client_id` and `client_secret` for the `oidc` block of `gateway.yaml`. That completes OAuth client registration, the first setup step for Claude Code's Claude apps gateway.